Parallel Search is a web search and research plugin in the Claude marketplace, and its listing states how calls are charged for users who sign in. In the listing's words, "Signed-in calls are billed at Parallel’s API rates after any included usage." Billing at those rates therefore applies once any included usage has been used.